Sorting files into year-and-month subfolders is how a wedding-photography platform keeps its Google Cloud Storage tidy, and each folder gets a short README. A developer wonders whether to extend the job to the bucket holding Claude's safety data.

Part of that bucket is off limits. Under customer-owned storage in Enterprise Frontier Safeguards (beta), the bucket has a folder named after your Anthropic organization ID. Don't move, change or delete objects in it, and don't add any. Both the reshuffle and the README break that rule, and changes to what the setup created can lose data or end Anthropic's access.

A single exception exists. Your team's response files go under `review-responses/` inside that folder. For the example organization ID `8a3f2c1e-5b7d-4e9a-a1c6-2f4e8d0b7c35`, that means `8a3f2c1e-5b7d-4e9a-a1c6-2f4e8d0b7c35/review-responses/`.